**Claude Opus 5 verbosity compared with earlier Opus models**

Claude Opus 5 gives longer user-facing responses by default than prior Opus models gave. Developers control that length by prompting for it explicitly. The instruction does not have to be elaborate, since a short request for conciseness is effective. Lowering the effort parameter, which governs how much the model thinks, is no substitute, because it does not reliably shorten what the user sees.